A release engineer wrote a check that runs before tool calls in Claude Code, as a PreToolUse hook. One morning the hook itself crashes, and he notices that a tool call from a Code Mode script went ahead anyway. He had expected the error to stop it.

This follows from a change in Claude Code 2.1.329. In Code Mode, where Claude's scripts make tool calls, a PreToolUse hook that errors no longer refuses a script's tool call. That matches how such hooks behave outside Code Mode.

When a hook has to refuse on failure, it needs an explicit setting. On a command, HTTP or MCP tool hook that must refuse, he sets:

```json
"onFailure": "block"
```

With that setting, a failure of the hook blocks the action.